An on-call engineer at an online retailer sees the line of waiting changes growing while almost nothing merges. The change at the front has failed the same mandatory test again and again.

The correlation table in the On-Call Kit's fictional example merge-queue reference (Anthropic's anthropics/oncall-kit repository) has a row for this. Depth growing with throughput near zero, plus a head pull request (PR) failing the same required check repeatedly, usually means a stuck head, described as "one PR masquerading as a systemic stall". The head is the PR at the front of a queue that processes in order.

The reference has Claude propose evicting the head PR, and a human takes the action. Afterward, depth should drain at the usual rate. The row's provenance reads "seen 3×: INC-104, INC-116, INC-126", which are fictional incident IDs.